The first time the maintainers of a subtitle-cleanup service told Claude to think less, their costs fell nicely. They lowered the setting again and saved less, while eval scores began swinging more between runs. They wonder whether something is misconfigured.

This is the shape to expect from the effort setting in an eval-driven cost-reduction search: savings saturate stepwise. Each step down saves less than the one before, and variance grows as effort drops. The rule is to stop inside the noise band, the range within which eval results vary by chance. Because the scores are noisier, each cut is judged by aggregate non-inferiority over multiple runs.

The maintainers should still re-check prompt-cache health after every effort decision, confirming that `cache_read_input_tokens` is nonzero in responses, since a broken cache distorts cost readings. The actual size of each step has to be measured on the subtitle service's own eval.